**How to handle a Claude-made Android widget that fails or shows the wrong thing**

Use these steps for home screen widgets that Claude builds in Claude for Android, a beta on the Pro, Max, and Ultra plans.

1. **Tap the notice.** A tap is the first response to "Couldn't update" and one of two responses to "Couldn't load widget."

2. **Open the widget's page if the trouble remains.** Tap the widget outside its buttons, or find it in Artifacts.

3. **Hand the repair to Claude.** For a "Couldn't update" notice that stays after the tap, use "Fix with Claude" or "Ask Claude" on the page if either appears. For "Couldn't load widget," ask Claude to fix it, either in the chat where the widget was made or in the Tell Claude what to change box.

4. **Check where sensitive text came from.** Claude is told to leave passwords and bank, card, or government ID numbers off a widget. If you see one anyway, remember that text from a connected app (a connector) can still display it. You can take back the app's access through "Permissions" in the menu at the top of the page, which deletes the widget's saved data.

5. **Report content when needed.** From the widget's page, tap the menu at the top and then "Report content."

A repair can cost you entries. Counts and lists you entered are lost if you ask Claude to change which services or actions the widget uses. Each change also counts toward your plan's usage limits.